At a regional accounting firm, the office manager wants all forty staff to use a document service from within Claude. She assumes she must either sign in once with a shared login for everyone or ask each person to set the whole thing up alone.

On Claude Team and Enterprise plans the work is split into two steps. First, an Owner adds the connector (an MCP server from the Connectors Directory) for the organization; Owners reach the directory through **Organization settings > Connectors**. Then members connect with their own accounts, so no shared login is involved. Enterprise plans add one more route for the first step: a member whose custom role includes managing the organization's libraries can also add a connector. That extra route is Enterprise only, so on a Team plan the office manager needs an Owner.